**Worked example: removing one-value enums from Go code for the Claude API**

A Go program that uses the beta Managed Agents types moves to v2 of the Claude Go SDK, which uses API version `2026-10-21`. In v2, a required field with only one possible value is a constant, typed from the `shared/constant` package like `TextBlockParam.Type`, and its old enum type no longer exists. The JSON for these fields stays identical, so the edits are confined to the Go code.

**The request.** The program builds a text block with `BetaManagedAgentsTextBlockTypeText`, a constant of the removed type `BetaManagedAgentsTextBlockType`. Deleting the field is enough, because an omitted field marshals as its one value.

```go
// Before
anthropic.BetaManagedAgentsTextBlockParam{
	Type: anthropic.BetaManagedAgentsTextBlockTypeText,
	Text: "Hello Claude!",
}

// After
anthropic.BetaManagedAgentsTextBlockParam{
	Text: "Hello Claude!",
}
```

**The struct with nothing left to set.** `BetaManagedAgentsAlwaysAllowPolicyParam` had `Type` as its only field. Version 2 adds a constructor for such structs, here `NewBetaManagedAgentsAlwaysAllowPolicyParam()`. Inside a union, a pointer to the empty struct is an accepted alternative:

```go
OfAlwaysAllow: &anthropic.BetaManagedAgentsAlwaysAllowPolicyParam{}
```

**The response.** The event switch compared against an enum constant that is gone, so it now uses the string:

```go
// Before
switch event.Type {
case string(anthropic.BetaManagedAgentsAgentMessageEventTypeAgentMessage):
}

// After
switch event.Type {
case "agent.message":
}
```

**The line that stays.** The program also sets `BetaManagedAgentsBashToolConfigParams.Type`. That field is optional, and optional fields keep their enums in v2. The same required-field change appears in the C#, Java, PHP, and Ruby SDKs.